**Questions and answers on agents as a "technology in transition"**

*Where does the phrase come from?*
It appears in The 2026 State of AI Agents Report, in which Anthropic describes what emerged from a survey on AI agents. The report calls the result "a clear picture of technology in transition."

*What does the report mean by an agent?*
It defines agents by contrast. Traditional software waits for human input, while an agent reasons through a problem, makes decisions and takes action autonomously. The report says that such systems handle work ranging from coding workflows with multiple steps to business processes that cross functions.

*What is changing, according to the report?*
Three things, each given as a starting point and a destination. The role of agents is shifting from the automation of tasks toward strategic impact. Their reach is widening from pilots confined to a single function toward deployment across functions. Their effect is growing from incremental gains in efficiency toward fundamental shifts in how work gets done.

*Does "cross-functional" appear in both the definition and the findings?*
Yes. The report lists cross-functional business processes among the work that agents handle, and it names cross-functional deployment as the direction in which single-function pilots are moving.

*Whose answers support this picture?*
Those of over 500 United States technical leaders from a range of company sizes and industries. Anthropic surveyed them in partnership with the research firm Material, asking about current use of agents and about opportunity in 2026.